An e-learning company's grading agents run on self-hosted Claude Managed Agents on Kubernetes. After a database restore, the old server is up, and the engineer needs to reach it from a laptop to redo a few changes and fix worker keys.

Port forwarding provides that connection. First the engineer puts the name of the server's Deployment in `$server`, then forwards port 8400:

```bash
server=$(kubectl -n cma-server get deployment -l anthropic.com/role=server -o jsonpath='{.items[*].metadata.name}')
kubectl -n cma-server port-forward --address 127.0.0.1 svc/$server 8400:8400
```

The forwarding command has to stay running, so it occupies the first terminal. In a second terminal, the engineer points the client at the server and does the correction work from there. The `cma-server-admin` commands for listing, revoking, and creating environment keys then reach the server with `-base-url http://127.0.0.1:8400`.